**Anthropic's first-party security cookies**

`__ssid`, `anthropic-device-id`, `anthropic-consent-preferences` and `cai_touch` are security cookies that Anthropic sets as the first party. `__ssid` is used on anthropic.com and claude.ai for 13 months. `anthropic-device-id` is used on claude.ai and console.anthropic.com for 10 months. `anthropic-consent-preferences` covers anthropic.com, claude.ai and claude.dev for 1 year, and `cai_touch` covers claude.ai for 1 year. They are necessary cookies, a category that cannot be refused.